A product ID planted in a review, pasted by a user, or hallucinated never reaches the backend in the commerce agent design Anthropic published on September 2, 2026. The check is a per-session list, kept by the harness, of each ID the server has given the model. Carts accept product IDs only if the server returned them to that session, while merchant tools accept listing and campaign IDs only if the agent has actually read them. The guide, "A guide to the anatomy of effective commerce agents," titles this rule "Writes and renders accept only server-issued IDs."